**Two things that stall the AWS credential chain in Claude Code**

Inside a container or VM, the AWS credential chain's probe to the instance metadata service, or IMDS, may never get a reply. A different stall comes from the AWS profile: its `credential_process` command may prompt for input that has no way of reaching it. In either situation, Claude Code waits out its limit, 60 seconds unless raised, without receiving credentials. These two are the common sources of the error detail `AWS default-chain credential resolve timed out`.